Who to ask for what, how the key systems connect, how to set up the environment, and walkthroughs of common tasks are the contents expected of an onboarding guide. This expectation is stated in the GitHub repository anthropics/knowledge-work-plugins, where the Engineering plugin's `documentation` skill lists the onboarding guide as one of its five document types.